`schedule` on a returned Claude Managed Agents deployment (beta API) holds the deployment's recurring cron schedule. It has `type: "cron"`, an `expression`, and an IANA `timezone` such as "America/Los_Angeles" or "UTC", along with computed timestamps for the next fire times and the last run. When the field is present, scheduled execution is enabled. A null value marks a manual-only deployment.

```json
"schedule": {
  "expression": "0 9 * * 1-5",
  "timezone": "America/Los_Angeles",
  "type": "cron",
  "last_run_at": "2026-03-16T16:00:09Z",
  "upcoming_runs_at": ["2026-03-17T16:00:00Z", "2026-03-18T16:00:00Z"]
}
```